**Q: What happens in the commerce-agents merchant agent when inventory-operations hands a slow mover over for pricing?**

The item arrives with its units, age and pace. The pricing-promotions skill in Anthropic's anthropics/commerce-agents repository then gives Claude three steps. It adds the margin room from pricing context, the data `get_pricing_context` returns for the listing, to those units, age and pace figures. It says which way the combined numbers point. And it stages the markdown only if the operator picks it. The handover alone is not enough to stage a price cut; under this skill the operator has to choose the markdown before Claude stages it.